**Pointing the initial scan at specific areas**

Some parts of a codebase may matter more to your work than others, and you may want Claude Code to concentrate on them when it first documents a project. Claude Code allows this: you supply special directions naming the areas of focus at the moment you start the scan that produces the project's `CLAUDE.md` summary. Those directions are given when running the `/init` command.